A model has just been released with published scores, and a scientist wants to know whether it handles their tasks better. Those public numbers reveal little about any one person's work. A benchmark of one's own, built from the tasks that matter and repeatable at each release, answers the question within minutes. Building one is covered under "Set benchmarks for the progress that matters to you" in the Claude Academy course AI Fluency for Scientists (beta).